A logistics coordinator named Devin keeps a pinned message listing who handles which warehouse, and he pastes it into each new thread so Claude knows whom to suggest. It gets tedious, and teammates forget to do it.

Claude Tag's memory covers this. Memory is a set of notes, called memory notes, that Claude can draw on in later threads. When Claude learns something that should still apply once the current thread ends, it writes a note on its own. A preference, a convention, who owns what, and a correction are all examples.

Devin doesn't have to wait for Claude to pick it up, and he needs no special role: anyone in the channel can ask Claude to add, correct, or remove a note. He writes `@Claude remember for this channel: Priya owns the east warehouse, Tom owns the west one`, and later threads can use it.